**Q: How does tres-import-contacts reach TRES, and what's its first call?**

Through MCP. Every GraphQL call made by the tres-import-contacts skill, part of the TRES Finance plugin for Claude Code, goes through the `execute` tool of the MCP server named user-tres-finance. The workflow opens with an authentication step in which Claude calls `get_viewer` with no arguments. That call serves two purposes: it confirms that the TRES session is active, and it lets Claude note the organization name. Reading and parsing the CSV or XLSX file of contacts comes after this step.